**Q: A colleague told me Claude Code can be set up to check our GitHub Actions workflows against our own security rules. Is that right?**

Your colleague is correct. According to Anthropic's guide "Scaling agentic coding across your organization," teams can configure a `/security-review` slash command in Claude Code that audits GitHub Actions workflows for security vulnerabilities. The audit works by checking the workflows against policies defined in the team's CLAUDE.md files, where the guide recommends writing explicit security policies for Claude Code to reference, such as "No hardcoded secrets in configuration files." The guide presents this as something you configure, in addition to running `/security-review` from the terminal for ad-hoc analysis before a commit.